**In `{"type": "anthropic", "skill_id": "pptx", "version": "latest"}`, I read `type` as the file type and `skill_id` as some ID I need to generate. Am I close?**

Neither guess fits. That object is an entry in `container.skills`, the list in a Claude Messages API request that sets which Agent Skills Claude can use, and its fields mean this:

- `type: "anthropic"` marks the Skill as Anthropic-managed.
- `skill_id: "pptx"` is the existing identifier of the PowerPoint Skill, so there is nothing for you to generate.
- `version: "latest"` selects the most recently published version of that Skill.

Read as a whole, the entry requests the newest published version of Anthropic's PowerPoint Skill. The request must also enable the code execution tool in `tools`, since Skills require it.